Most attempts end in failure when a render-farm operator asks a Claude Opus 4.7 agent to untangle broken environments from the shell. Each failure still bills its tokens, so the rare success is expensive.

On work that older models mostly fail, the pass rate decides what an upgrade saves. Anthropic's Terminal-Bench 3 runs, where an agent works alone on one written task and tests check the result, show this at `high` effort:

- Claude Opus 4.7 to Claude Opus 4.8: from 7% to 15% solved, and from $183 USD to $63 USD per solved task.
- Claude Opus 4.8 to Claude Opus 5: from 15% to 41% solved, and from $63 USD to $28 USD per solved task, a 56% saving.

The operator should replay past incidents on a newer Opus and divide total spend by jobs solved.